Between the moment Anthropic approves a company's application and the moment a platform reroutes that company's Claude API requests, those requests keep running through the workspace with 30-day retention. The company, an end customer of the platform, should hear this from the platform: being approved isn't yet the same as having zero data retention (ZDR). What starts ZDR is the platform's move of the end customer's traffic to the workspace with ZDR, made once the status of the data retention exemption is `active`.